**Was a token renewal even tried?**

Lena integrates a CRM with an agent through an MCP server. A customer's stored login stopped working, and she wants to know whether a renewal was attempted and what the token service answered.

She validates the credential with the Claude API beta endpoint `mcp_oauth_validate`, which live-probes an MCP OAuth credential in a vault. The `refresh` field of the response describes the refresh-token exchange attempted on a 401. It is null when no refresh was attempted.

Inside `refresh`, `status` gives the outcome, and `http_response` is the captured HTTP error response from the token endpoint. That response is populated only when the refresh `status` is `failed`. Lena's code therefore checks that `refresh` is not null, then checks for `failed`, and only then reads `refresh.http_response.status_code` and `refresh.http_response.body`.